**I renamed an agent file and now I have two agents**

*I expected `ant apply` to follow the rename, or at least remove the old one.*

It does neither by default. With `ant apply`, the `ant` CLI command that manages Claude API resources as files, removing a file only produces a warning, and the resource stays. A rename looks like one deleted file plus one new declaration, so a new resource appears while the old one lingers. Clean up with:

```bash
ant apply --prune
```

What `--prune` does depends on the kind: a skill is deleted, while other resources, such as your old agent, are archived.